Every Monday, an operations assistant at a video game studio copies names out of an admin screen to see who recently joined the studio's Claude Enterprise organization. A developer offers to automate the chore.

The Admin API's member list, `GET /v1/organizations/users`, suits the job because it returns members newest first. With `ANTHROPIC_API_KEY` set to an Enterprise Admin API key that has the `read:members` scope, the Python SDK code is:

```python
client = anthropic.Anthropic()

users = client.organization.users.list(limit=20)

for user in users:
    print(f"{user.id}: {user.email} ({user.role})")
```

The underlying response holds a `data` array next to `has_more`, `first_id` and `last_id`. Each entry in `data` has a `type` of `"user"`, an `id` such as `user_01AbCdEfGhIjKlMnOpQrSt`, and the fields `email`, `name`, `role` and `added_at`. The `added_at` timestamp, for example `2026-06-12T09:14:03Z`, gives the developer a date to show beside each newcomer.